To get a readable note from Claude Opus 5.5 before its tool calls in Python, ask for the note in the system prompt, use adaptive thinking with the `"updates"` display, and name the beta. Here `tools` and `messages` stand for the app's tool definitions and conversation.

```python
client = anthropic.Anthropic()

response = client.beta.messages.create(
    model="claude-opus-5-5",
    max_tokens=16000,
    system="Before each tool call, say what you found and what comes next.",
    thinking={"type": "adaptive", "display": "updates"},
    betas=["thinking-display-updates-2026-08-18"],
    tools=tools,
    messages=messages,
)
```

The notes are progress updates, and this Messages API request goes through the Python SDK's `client.beta.messages.create` method because their display setting is in beta.